**Q: The Agent Battle projector page froze mid-event. If I end up restarting the server, the scores survive, correct?**

Correct, though a restart is the last of three steps. In Agent Battle, Anthropic's Minecraft workshop on Claude Managed Agents, the projector page is called the cast view. When it stops updating, refresh the browser tab first. If that fails, check `EVENT_URL/api/config`, where `EVENT_URL` is the address of your deployed event server. Should that endpoint not respond, restart the service from your hosting dashboard. On Fly, use the web UI button or this command:

```bash
fly apps restart <app>
```

The runbook says bots reconnect within seconds and scores are not lost, because a snapshot is kept on disk or volume.